**Sharing plugin eval results from a CI job**

Suppose a CI job tests a Claude Code plugin and the team wants a readable record attached to each build. What they need is a file that carries everything inside itself and loads nothing from the network. The `claude plugin eval` command produces exactly that: a single standalone HTML file named `report.html`. The same file works locally too, opened directly from disk.